`go.opentelemetry.io/otel/exporters/stdout/stdouttrace` provides the console exporter, the part that prints spans, for OpenTelemetry tracing of the Anthropic Go SDK. Three other packages accompany it. `go.opentelemetry.io/otel` handles registration, `go.opentelemetry.io/otel/propagation` supplies the propagator that writes trace context into headers, and `go.opentelemetry.io/otel/sdk/trace`, imported under the name `sdktrace`, builds the tracer provider.

```go
import (
    "go.opentelemetry.io/otel"
    "go.opentelemetry.io/otel/exporters/stdout/stdouttrace"
    "go.opentelemetry.io/otel/propagation"
    sdktrace "go.opentelemetry.io/otel/sdk/trace"
)
```